A bookkeeping agent pulls invoices from vendor websites, enters them into an old desktop accounting program, and records progress through an in-house tool. The developer expected to need separate requests for the web half and the desktop half.

One Messages API request can carry all of it. The browser use tool (`browser_toolset_20260801`) can sit in the same `tools` array as custom tools and other Anthropic-provided tools, including any version of the computer use tool that the chosen model accepts. The computer use tool suits tasks needing a whole desktop and works through screenshots and coordinates alone.

The two tools operate independently, and their coordinate systems differ. Browser coordinates are viewport pixels, whereas computer coordinates are desktop screenshot pixels. The agent's code should apply a browser click's coordinates to the page viewport and a computer click's coordinates to the desktop screenshot.